**AD FS plus Claude Desktop on 3P: my relying-party identifier is a GUID and `resource` won't match. Why?**

A value with no scheme is sent as `https://<value>`, so a plain name or a GUID does not match the identifier on your trust. For AD FS, the `resource` attribute of `inferenceIdpOidc` (available since version 2.7032.0) has to be one of the relying-party trust's identifiers. The fix is to add an `https://…` or `urn:…` identifier to the trust and enter that value in `resource`.

This attribute sets the access-token audience, and it is used only with `bearerTokenType` set to `access_token` and an identity provider that supports RFC 8707. Once you change it, users must sign in again.